**Q: I built the usual Python loop for Claude Managed Agents async tools, with sets for handled events, answered calls and approvals. Can I restart the process and resume, or point it at someone else's session?**

Not as written. The pattern holds its records in memory:

```python
seen: set[str] = set()      # event IDs already handled
closed: set[str] = set()    # IDs of calls that have a result
approved: set[str] = set()  # IDs of calls this client allowed
```

A restart wipes them, so the loop handles stream reconnects within one process but doesn't survive a restart. It is meant for one turn at a time, on a session that the same process created. To run each call only once across restarts, record a call's event ID before starting it, and its result before sending it, in storage that outlives the client.